Why would a setup interview want an old issues memo? A deal lawyer at a manufacturing company asks this while configuring the corporate-legal plugin from Anthropic's claude-for-legal repository. The memo is one of the plugin's seed documents, the samples a user shares during the cold-start interview, along with minutes, consents and an org chart. These documents drive format extraction, which is how the plugin picks up his house format. The cold-start-interview skill warns that skipping them silently means every future output will be in a generic template instead of house format. For that reason Claude is told to ask for each one and actually wait. He can paste the contents or share a file path, and if he says "skip for now," the gap is flagged in his practice profile rather than passed over.